`GET /v1/compliance/organizations/{org_uuid}/roles/{role_id}/permissions` is the "List Compliance Role Permissions" endpoint of the Claude Compliance API. It lists the permissions of a Compliance Role. The path carries two parameters: `{org_uuid}` for the organization and `{role_id}` for the role whose permissions are being listed.

```
GET /v1/compliance/organizations/{org_uuid}/roles/{role_id}/permissions
```